**Worked example: a status ledger for five latency changes**

A team runs a Claude API workload that has a quality eval and an approved measuring budget, so it is doing a measured latency search. The sweep over model, effort and thinking is finished, and five other levers remain, labeled A to E. Each gets one measurement, always against the baseline, meaning the current setup. B is not tested on top of A even if A was kept, because the order of testing would then shape the verdicts.

The ledger uses three terms. The bar is the quality the eval must reach, the chosen wait is the latency metric being shortened, and the second wait is another wait on which the plan may set a limit.

| Change | What was measured | Status |
|---|---|---|
| A | Chosen wait shorter, no loss of quality, no added cost | kept |
| B | Chosen wait shorter, cost per task higher | kept, noted as a trade |
| C | A limit; quality held | kept |
| D | Seconds within the noise, point estimate favorable | can't tell, still in play |
| E | Over the second-wait limit by more than the noise | dropped |

Row C is judged differently because a limit does a different job. Its entry records that quality held, how many tasks the limit ended, and what the worst case has become. Row B would equally be a trade if its price were paid in quality.

"Can't tell" also covers quality that lands within the noise of the bar, and such a change stays in play only where its point estimate is favorable. Two other findings lead to "dropped": missing the bar by more than the noise, and making the targeted thing measurably worse. Each status carries a one-line reason.